Code execution and file creation is the Claude app capability that lets Claude run code in a sandboxed computing environment, and it covers advanced data analysis and data science as well as documents. Claude can write Python scripts for analysis, render data visualizations as image files such as PNG, process CSV, TSV and other data files that you upload, and build machine learning models. The capability is offered on Free, Pro, Max, Ultra, Team and Enterprise plans, on the web, Claude Desktop and Claude Mobile.